`BetaAPIKey` is the object returned by Enable API Key (`POST /v1/organizations/api_keys/{api_key_id}/enable`), the endpoint in the Claude API's beta organization API that turns a disabled key back on. The example HTTP 200 response has eleven fields: `id`, `created_at`, `created_by`, `expires_at`, `key_type`, `name`, `partial_key_hint`, `principal`, `scope`, `status` and `type`. In it, `status` is `"active"` and `type` is `"api_key"`.